A chart on a custom hillclimb results page is optional. The page, built beyond the standard `report.html` for an eval hillclimb that improves a Claude app round by round, already carries a row per variant and a table with a row per case. When a chart is added to it, the plot is limited to what was tried in each round, and the rounds appear in order.